A backend developer named Tomasz is reading through the Research Desk, the Claude Managed Agents workshop sample in anthropics/cwc-workshops. He wants to know how the agent gets ready to fetch SEC filings when the weekly run begins.

The answer is step 1 of the weekly memo prompt, `research-desk/prompts/memo_task.md`. Before any other work, the agent is told to set up EDGAR access with this command:

```
export EDGAR_IDENTITY="{edgar_identity}"
```

Here `{edgar_identity}` is one of the template's placeholders, and `EDGAR_IDENTITY` is the environment variable that it sets. The same step tells the agent to use the `edgartools` package as documented in its edgartools skill, so the prompt itself carries no usage details for the package. Tomasz will also find that `edgartools` is the only Python in the system and that it runs inside the agents' sandbox.